**Q: My Claude Code sessions have a 200K context window, `idleCompaction` is at its default, and I've never once seen a conversation compacted while I was away. Why not?**

The default size threshold is out of reach for you. Idle compaction, which summarizes a long conversation you've left idle, needs the context to reach 200,000 tokens by default. On a 200K context window, auto-compaction runs before the conversation gets there. Lower the threshold in settings.json so these conversations qualify, for example to 150,000:

```json
{
  "env": {
    "CLAUDE_CODE_IDLE_COMPACT_MIN_TOKENS": "150000"
  }
}
```

The other conditions still apply, including the one-hour prompt cache TTL and about an hour of idle time with your computer awake.